**We catch `APIStatusError` and log fields from `.response`. Will those handlers break on `anthropic` Python SDK 1.x?**

Reading attributes keeps working. In SDK 1.x, `APIStatusError.response` and `APIConnectionError.request` hold objects from `httpx2`, the API-compatible fork of `httpx`, and their attributes are identical to the old ones. What must change is code that names the old classes, meaning `isinstance` checks and type annotations:

```python
# Before
isinstance(err.response, httpx.Response)

# After
isinstance(err.response, httpx2.Response)
```

Make the matching edit for connection failures: `httpx.Request` becomes `httpx2.Request` wherever `APIConnectionError.request` is checked or annotated. Searching your error-handling modules for `httpx.Response` and `httpx.Request` will find the lines that need attention.